**Q: What does triage-nda actually do?**

It pre-screens an incoming non-disclosure agreement (NDA) and sorts it for routing. The skill is part of the Legal plugin in Anthropic's GitHub repository anthropics/knowledge-work-plugins. It checks the NDA against screening criteria and assigns one of three classifications: GREEN means standard approval, YELLOW means counsel review, and RED means full legal review. You invoke it as a slash command:

```
/triage-nda
```

Its argument hint is `<NDA file or text>`, so the command takes either the document or its text. The skill assists with legal workflows but does not provide legal advice, and qualified legal professionals should review its analysis before anyone relies on it.